**I'm thinking of trying the Oxylabs plugin for Claude, but a lot of the sites I care about build their content with JavaScript. Am I right that it only hands back static pages?**

No, JavaScript-rendered pages are covered. The Oxylabs Web API plugin, made by Oxylabs for the Claude marketplace, returns full web pages as clean Markdown, and its listing explicitly includes pages whose content is rendered by JavaScript. Page text is one of three kinds of output from the plugin. The second is search results, available for any country, and the third is company profiles, which come from its company lookup. A JavaScript-built site is therefore within what the plugin is described as reading, and Claude receives the page in Markdown form.